**The `unavailable`, `skipped`, and `shared` flags**

`tool_response.bashEditDiff`, the public beta record of Bash file changes that Claude Code v2.1.269 or later gives to `PostToolUse` hooks, has three boolean flags:

* `unavailable` is set when the diff is incomplete or couldn't be taken.
* `skipped` is set for a Git command that moves the working tree, such as `git checkout` or `git stash`, so Claude Code takes no diff.
* `shared` is set when another Bash tool call, such as a subagent's, ran in the same repository at the same time, so some listed changes may be that command's.